Before rotating a tunnel token or renewing a server certificate on a Docker Compose host running Claude Platform MCP tunnels, a research preview feature, check which directory your shell is in. The upgrade commands use relative paths such as `data/tunnel-token`, `data/tls.crt` and `data/ca.key`, and programmatic token rotation also involves editing `docker-compose.yaml`. The place to run all of these commands is the `mcp-tunnel/` deployment directory.